**How do I restrict a field to a fixed set of labels?**

*New to Claude structured outputs. I'm classifying tickets as low, medium or high, and my code compares the strings directly.*

Use `enum` for a list of allowed values, or `const` for a single fixed value. The output matches these values exactly, which suits direct comparison.

```json
{ "type": "string", "enum": ["low", "medium", "high"] }
```

Both keywords take strings, numbers, booleans, or nulls only. Complex types within an enum return a 400 error, so you can't list whole objects as the choices. One caution: some structured outputs rules and limits differ on Claude 5.5 and earlier models, so check those differences if you use one of them.